**What stops curl or a script from calling the MCP Inspector**

curl, scripts and other non-browser clients can send requests that carry no `Origin` header. In MCP Inspector v2, such requests bypass origin checking altogether, and the API bearer token is what actually holds them back. The check they bypass has a narrower job, which is keeping other web pages from controlling the Node backend. It is configured through the `ALLOWED_ORIGINS` allow-list.